**Confirming that a report was handed over**

An accounting app emails each customer a PDF summary that Claude builds with the Claude API's code execution tool, which runs commands in a sandboxed container. The email step fails whenever no file comes back.

Files are returned only from `$OUTPUT_DIR`, the empty directory that each `bash_code_execution` shell call receives. The tool's description already instructs Claude to share files by copying them there. However, the result's `content` list, which holds the captured `file_id` entries, is not passed to Claude, so it can't serve as Claude's check.

Because the app relies on getting the PDF, its prompt should ask Claude to copy the file and list the directory within one command:

```bash
python /tmp/make_report.py && cp /tmp/report.pdf "$OUTPUT_DIR/" && ls "$OUTPUT_DIR"
```

When `report.pdf` appears in the `ls` output, that confirms the capture.